To confirm that a Claude Code plugin's Model Context Protocol (MCP) server entry is complete, an author can ask six questions. Is the type stated as stdio, SSE, HTTP or ws? Is the field that type needs, `command` or `url`, filled in? Has authentication been set up? Are the environment variables documented? Do connections use HTTPS/WSS rather than HTTP/WS? Do paths use `${CLAUDE_PLUGIN_ROOT}`? These correspond to the configuration checklist of the mcp-integration skill in the plugin-dev plugin.